**Finding the platform with the most model options**

Six Opus versions (Claude Opus 5.6, 5.5, 5, 4.8, 4.7, 4.6), four Sonnet versions (5.6, 5.5, 5, 4.6), four Mythos entries (5.2, 5.1, 5 and Claude Mythos Preview), three Fable versions (5.2, 5.1, 5) and Claude Haiku 5.5 add up to 18. A developer who wants that full range for summarizing a conversation without halting it finds it on one platform, the Claude API. The feature is background compaction on the Messages API; it is in beta and needs the `compact-2026-09-04` beta header.